**JSON from reasoning tasks on Claude Sonnet 5.5**

*My pipeline asks for JSON after a reasoning step. I figured Claude Sonnet 5.5 takes the same prompts as Claude Sonnet 5. True?*

Don't assume so. JSON output on reasoning tasks is one of eleven areas where "Prompting Claude Sonnet 5.5" describes differences from Claude Sonnet 5. The other ten are effort calibration, running without up-front thinking, initiative and scope, user-facing progress updates, tool use in chat, tool-call handling, mid-turn user messages, verification on coding tasks, complex visual inputs, and safeguard refusals. Check your pipeline's prompts against that guide, and then apply the general prompting techniques for current Claude models.